A Go application may want no automatic retries across its client, or more than the default two for one Claude API call. The Anthropic Go SDK handles both through a single option, `option.WithMaxRetries()`, accepted at client creation and as a trailing argument on a request. Below, `ctx` is a `context.Context` and `params` is an `anthropic.MessageNewParams` value.

```go
// Every request: retries disabled
client := anthropic.NewClient(option.WithMaxRetries(0))

// This request only: up to 5 retries
message, err := client.Messages.New(ctx, params, option.WithMaxRetries(5))
```